# Field notes: trying Claude in Amazon Bedrock with the tools on one laptop

**09:10.** The goal is a reply from `anthropic.claude-opus-5-5` through `bedrock-mantle`, the Amazon Bedrock endpoint for the Messages API. Model access is enabled, and temporary AWS credentials are exported.

**09:15.** I ruled out the `ant` CLI. It has no request signing for `bedrock-mantle`, although `bedrock-runtime` is reachable from it. That leaves cURL or an Anthropic SDK.

**09:20.** cURL needs the signing option, the key pair and three headers:

```bash
curl https://bedrock-mantle.us-east-1.api.aws/anthropic/v1/messages \
  --aws-sigv4 "aws:amz:us-east-1:bedrock-mantle" \
  -u "$AWS_ACCESS_KEY_ID:$AWS_SECRET_ACCESS_KEY" \
  -H "x-amz-security-token: $AWS_SESSION_TOKEN" \
  -H "content-type: application/json" \
  -H "anthropic-version: 2026-10-21" \
  -d '{
    "model": "anthropic.claude-opus-5-5",
    "max_tokens": 1024,
    "messages": [{"role": "user", "content": "Hello, Claude"}]
  }'
```

**09:35.** For Python I ran `pip install -U "anthropic[bedrock]"`, which adds the `bedrock` extra. The same request becomes:

```python
from anthropic import AnthropicBedrockMantle

client = AnthropicBedrockMantle(aws_region="us-east-1")
message = client.messages.create(
    model="anthropic.claude-opus-5-5",
    max_tokens=1024,
    messages=[{"role": "user", "content": "Hello, Claude"}],
)
```

**09:50.** Colleagues asked about three other languages, so I wrote down their installs. PHP and Ruby each pair the Anthropic package with an AWS library. Rust switches on a crate feature named `bedrock` and brings in `tokio` with two features of its own.

```bash
# PHP
composer require anthropic-ai/sdk aws/aws-sdk-php
# Ruby
bundle add anthropic
bundle add aws-sdk-core
# Rust
cargo add anthropic --features bedrock
cargo add tokio --features macros,rt-multi-thread
```